**Placing a late result on a continue request**

A late result is an async tool result sent for an earlier call, and a running result reports that a call is still running. On a message thread in the Claude Messages API, both travel on a continue request (any request after the one that creates the thread) like any other new message. The late result has a placement rule: it goes in the request's first message, ahead of any text. Elsewhere in `messages`, it can cause a 404 error or the `unexpected tool_use_id` error.